**Turning Claude's weak arrows into measures**

Claude can convert a theory-of-change diagram drawn in chat into a data plan. In the diagram, arrows link the steps of a program's causal chain, and Claude flags some of them as weak. A user asks for one thing to measure this year for each weak arrow, and Claude proposes one concrete thing to track per shaky assumption. The resulting list is something a program officer can bring to an evaluation conversation.